A finance analyst named Tomasz maintains a pile of scripts that open workbooks, copy cells and rebuild monthly tables. He would like to see how Claude handles that kind of file before he rewrites anything, and he prefers a runnable example to a description.

Anthropic's Claude Agent SDK demos repository has a matching sample, the Excel Demo, which demonstrates working with spreadsheets and Excel files using Claude. It lives in the `excel-demo` directory:

```bash
git clone https://github.com/anthropics/claude-agent-sdk-demos.git
cd claude-agent-sdk-demos
cd excel-demo
```

From there Tomasz follows the README inside that directory, which has the setup and usage instructions for this demo. The Excel Demo is intended for local development only, so it serves as something to learn from on his laptop. It should not be deployed to production or used at scale for the monthly close.